Before writing any application code for a bike-share support bot, a developer wants proof that his terminal can sign in to AWS, so that later failures against Claude aren't confused with login problems. Setup for Claude on Amazon Bedrock's `bedrock-runtime` endpoint begins with exactly that check.

He first installs the AWS CLI (AWS's command-line tool) at version `2.13.23` or newer. Next come credentials. He can enter them with the AWS configure command, or find them by opening **Command line or programmatic access** in the AWS dashboard and following the directions in the window that appears. Finally he confirms that they work:

```bash
aws sts get-caller-identity
```

These steps assume that he already has an AWS account with programmatic access configured. Once the credentials check out, he can install an SDK for reaching Bedrock.